# Deny, deny and block, or block alone: choosing for a directory connector

An administrator who does not want a requested connector has a few options in the Claude API's Connectors API. Two terms matter. A Connector Request collects members' requests for one connector in the connector directory. A Connector Request Block stops members from asking for that connector.

**First, confirm eligibility.** The Connectors API is a beta for Claude Enterprise organizations, used with the header `anthropic-beta: ce-connectors-2026-09-16`. A Claude Platform (Claude Console) organization cannot call it. An organization with HIPAA readiness enabled cannot either.

**Members are waiting, and the answer is only "no" to them.** Call `POST /v1/organizations/connector_requests/{directory_connector_id}/deny` without `block`. The parameter defaults to `false`, so all waiting members are denied and the call sets no block.

**Members are waiting, and they should stop asking.** Make the same call with `block` set to `true`. It denies the waiting members and sets a Connector Request Block too.

**The request is already `denied`, and a block is now wanted.** The deny call is accepted as a retry in this state. Sent with `block` set to `true`, it sets the block provided none exists yet.

**The request is `approved`.** Deny is the wrong tool here. With the request approved and no member waiting, the endpoint returns `400` with error code `connector_request_approved`. Set a Connector Request Block instead when members should be unable to ask for the connector again.